**Where user details go in the Zoom Virtual Agent context-refresh example**

A visitor's first name and email address, together with the environment and API key, are collected in a single object on `window` in the Zoom plugin's Runtime User Context Refresh example for Virtual Agent:

```javascript
window.zoomCampaignSdkConfig = {
  env: 'us01',
  apikey: 'YOUR_API_KEY',
  firstName: 'Ada',
  email: 'ada@example.com'
};
```

The name and address shown are illustrative values, and the key is a stand-in for a real one, while `env` holds 'us01'. That object, in this partner-built plugin from anthropics/knowledge-work-plugins, is called `window.zoomCampaignSdkConfig`.